**What red and yellow hook entries mean in Claude Code**

Red marked a failed hook and yellow marked a hook that stopped Claude once Claude Code 2.1.326 arrived on November 16, 2026. Earlier versions had drawn failures in grey. Beneath each of these lines the cause was shown. The colors and the added explanation came from an improvement to how the transcript presents hook failures, blocks and timeouts.